**Q: My bot's login to the Zoom Meeting SDK on Windows came back with `AUTHRET_OVERTIME`. I assume that's the code for a bad JWT?**

That is a different code. `AUTHRET_OVERTIME` means the operation timed out, while an invalid JWT token is reported as `AUTHRET_JWTTOKENWRONG`. Both are values of `AuthResult`, the type that describes the outcome of authentication and that `GetAuthResult()` on `IAuthService` returns. The Zoom plugin's Meeting SDK Windows reference, in Anthropic's knowledge-work-plugins repository, lists four of them: `AUTHRET_SUCCESS` for successful authentication, `AUTHRET_KEYORSECRETEMPTY` when the key or secret is empty, `AUTHRET_JWTTOKENWRONG` when the JWT token is invalid, and `AUTHRET_OVERTIME` when the operation timed out.